A desktop support technician at a logistics company raised the assumed context size on his own laptop, and his Claude Desktop sessions on the gateway's custom alias stopped compacting near 200K tokens. Compacting means summarizing a long conversation to keep it within the model's window. His colleagues on the same LLM gateway still see compaction at the old size.

The reason is that `CLAUDE_CODE_MAX_CONTEXT_TOKENS` is set per device. It goes in the `env` block of Claude Code managed settings, and every machine that needs the larger window needs the entry, for example with the value `500000`. It affects only unrecognized model IDs where a session would assume 200K tokens. Before rolling it out, he should know that new managed settings can replace Claude Desktop's policy, sandbox included, so each device should get the key through the "Add a key to Claude Code managed settings" procedure.